**Checking what role a service account has in a workspace**

To learn the role of each service account in a workspace, list the workspace's members with the beta Claude API endpoint List Service Account Workspace Members (`GET /v1/organizations/workspaces/{workspace_id}/service_accounts`). Every returned membership reports the role, with a value such as `workspace_admin`, in a field named `workspace_role`. Archived service accounts and the implicit default-workspace membership do not appear in the list, so their roles are not shown there.